**Trust required to create or edit a telemetry destination**

Telemetry from any workspace of the organization, in any region, can be exported by a single destination on Claude Platform on AWS. Whoever may create or edit destinations must therefore be trusted with all of it, and a workspace ARN cannot narrow the grant, since the permissions are account-scoped and use `Resource: "*"`. Creating one through `POST /v1/organizations/telemetry_destinations` needs `CreateAccountTelemetryDestination`. Editing one through `POST /v1/organizations/telemetry_destinations/{id}` needs `UpdateAccountTelemetryDestination`.